Every time candidate settings of model, effort and thinking are run over a set of eval tasks for a Claude API workload, the setup in use today runs over those same tasks too, interleaved with the candidates. No pass, as such a run is called, omits it. In the measured latency search, that ever-present current setup goes by the name baseline.